**Availability check: "Can our organization use this where we run?"**

Claude Platform releases often carry a platform or plan condition. This checklist applies four such conditions from September 2026 to a Claude Enterprise organization that runs some workloads on the Claude API and others on cloud platforms.

**Is Claude Opus 5.5 on our platform?** At its launch on September 22, 2026, `claude-opus-5-5` was offered in five places: the Claude API, Claude in Amazon Bedrock, Claude Platform on AWS, Claude Models on Google Cloud (Google managed) and Claude in Microsoft Foundry. It was built for long-running agentic coding and knowledge work, with 128k max output tokens and a 1M token context window. The announced price was $4 / $20 USD per MTok (million tokens), against $5 / $25 USD for Claude Opus 5.

**Can we use fast mode with it?** The September 22 release made fast mode available for Claude Opus 5.5 on the Claude API, with research preview status.

**Will our computer use integration carry over to Claude Opus 5.5?** The answer depends on the platform. On Amazon Bedrock, the earlier `computer_20251124` tool kept working. On the Claude API and on Claude Models on Google Cloud (Google managed), that tool returned a 400 error, and the model required the `computer_toolset_20260801` toolset.

**Can we retrieve Claude in Chrome transcripts?** This condition concerns the plan. On September 18, 2026, the Compliance API's local session endpoints started returning them, in beta for Claude Enterprise organizations. The sessions have the `product_surface` value `claude_in_chrome`, and access needs your existing Compliance Access Key with the `read:compliance_user_data` scope.